# Design note: a transcript viewer for Python Agent SDK sessions

The viewer records messages from a Claude Agent SDK for Python session and shows them grouped by turn and by agent. This note settles which fields drive each part of the display.

**What an assistant row stores.** Every `AssistantMessage` supplies `content` (a list of `ContentBlock` items) and `model` (the model that generated it). The remaining fields, `parent_tool_use_id`, `error`, `usage`, `message_id`, `stop_reason`, `session_id` and `uuid`, are optional and default to `None`, so their columns accept empty values. The per-step token counts in `usage` share their keys with `ResultMessage.usage`.

**Row identity.** Rows are keyed on `uuid`, the unique identifier of a message within the session transcript. `message_id` was rejected for this job. It is the API message ID, and several messages from one turn carry the same value, so using it as a key would let rows overwrite each other. The viewer uses it for grouping.

**Nesting.** A subagent is an agent that Claude starts through a tool call. For its messages, `AssistantMessage.parent_tool_use_id` holds the ID of the tool call that first started it, while main-session messages have `None` there.

```python
if isinstance(message, AssistantMessage):
    lane = message.parent_tool_use_id or "main"
    rows[message.uuid] = (lane, message.message_id, message.model)
```

**Provenance badges.** Some `UserMessage` values are injected turns, for example task notifications and peer messages. On these, `origin` (typed `MessageOrigin | None`) gives the provenance, and the viewer draws a badge. A value of `None` means that the CLI did not attribute the message, so no badge appears. Because `origin` requires Python Agent SDK 0.2.137 or later, that is the viewer's minimum version.